Text under the `user` role isn't always something a person typed. When a Claude Enterprise organization reads a transcript of a session on a user's machine through the Claude Compliance API, skill content appears if the client sent it as message content, with no marking that separates it from the user's other text. The same role also carries project instruction files, such as `CLAUDE.md`, as ordinary content.